A cardiologist, Dr. Lindqvist, reads the drafted background and design sections for her study and asks where their content came from.

Her draft was produced with the clinical-trial-protocol skill for Claude Code from Anthropic's `anthropics/healthcare` repository. Its Step 2 subskill, Clinical Protocol Foundation, builds Sections 1-6 from two sets of data. The intervention metadata supplies the intervention type, name, indication and initial context. The Step 1 clinical research summary supplies similar trials, FDA guidance, disease background and the recommended design. The selected protocol template provides the structure and regulatory requirements that the sections follow, adapted to this specific intervention and indication. To trace a statement, she can open `waypoints/intervention_metadata.json` and `waypoints/01_clinical_research_summary.json`, the two files the subskill loads.